Finding candidates who have spent more than two weeks in the Onsite stage for a backend engineer role is one typical request a user might make of Claude. A second is summarizing the scorecards from a candidate's final round, and a third is creating an opening for a new Design Lead role in a London office. These three uses are the example prompts shown in the Claude marketplace listing for the Greenhouse connector, which runs on the official Greenhouse MCP server.